# Decision Guide: Is a Task Suited to the Ralph Loop Plugin?

Ralph Loop, a Claude Code plugin published in Anthropic's anthropics/claude-plugins-official repository on GitHub (directory `plugins/ralph-loop`), applies the Ralph Wiggum technique. Geoffrey Huntley pioneered this iterative development methodology, which is based on continuous AI loops. The plugin's help command lists the work that Ralph suits and the work it does not, and those lists can be turned into questions.

**Are the success criteria clear?** Well-defined tasks with clear success criteria are listed as a good fit. Tasks whose success criteria are unclear are listed as a poor one.

**Does the work need repeated passes?** Ralph is recommended for tasks that require iteration and refinement, and for iterative development with self-correction. One-shot operations are on the list of things it is not good for.

**Does a person have to decide something?** Tasks that require human judgment or design decisions are not suited to Ralph.

**Is the project new?** Greenfield projects appear among the good uses.

**Is it a production issue?** The help command says Ralph is not good for debugging production issues and advises targeted debugging instead.

**What if the loop fails on a suitable task?** The help command reports that the technique is described as "deterministically bad in an undeterministic world". Its failures are predictable, and this makes systematic improvement possible through tuning of the prompt.